An owner or primary owner who wants organization events from claude.ai as a CSV file can download one from the settings pages. Under **Organization settings**, the Data and privacy page offers this download. The feature is called the audit log export, and it is not part of the Compliance API, although the two overlap in purpose.